**Spring AI auto-configuration in the Java MCP client quickstart**

Spring AI MCP auto-configuration and boot starters are the foundation of the Java quickstart for building a Model Context Protocol (MCP) client. The quickstart is a demo in which a starter dependency creates the MCP clients from configuration. It does not teach manual construction of clients. Creating sync and async MCP clients by hand is explained in the Java SDK Client documentation at https://java.sdk.modelcontextprotocol.io/. The demo client uses MCP protocol version 2025-11-25.